**We create IAM roles constantly, so I'd rather wildcard them all in our Claude API federation rule. What's the downside?**

You would be opening Claude API access far wider than the workloads you have in mind. In a Workload Identity Federation (WIF) rule, a `subject_prefix` such as `arn:aws:iam::123456789012:role/*` matches every IAM role in that AWS account. Any principal that can assume any matching role can then obtain a federated Anthropic token, whether or not the role was built for calling Claude.

Keep the `match` block as narrow as the use case allows. Name the full role ARN, `arn:aws:iam::<account>:role/<role-name>`, and leave off the trailing `*` so that other roles in the account do not match.